**Getting a second opinion with no teammate around**

Late on a Friday, Owen has a new rate limiter that Claude Code wrote with him over an hour of back-and-forth. His colleagues are offline, and asking the same session to critique its own code feels like asking an author to grade their own essay.

A second Claude Code session works as an independent reviewer, because it hasn't watched the code being written. Owen leaves the first session open and starts another in the same checkout, then points it at the file:

```text
Review @src/middleware/rateLimiter.ts
```

Using the same checkout lets the reviewer look at the very file the first session produced. When the findings come back, Owen has two ways to act on them. He can paste them into the first session, or he can ask the reviewer session to send them.